**Three planning and design skills in the Knock plugin, compared**

The Knock plugin, listed in the Claude plugin marketplace on claude.com, offers skills and MCP tools for building notifications with Knock. Three of its skills deal with which messages a product should send and how to shape them. Their marketplace descriptions overlap in vocabulary, so the differences are set out side by side.

| Skill | What it does | Scope |
|---|---|---|
| `knock-lifecycle-opportunities` | Scans for activation, engagement and retention moments and recommends lifecycle messaging opportunities | A product codebase |
| `knock-product-messaging-strategy` | Designs a messaging system that drives activation, engagement and retention while controlling fatigue | A cross-channel product messaging system |
| `knock-notification-best-practices` | Gives guidelines for designing, writing and implementing effective notification systems | Email, push, SMS, in-app and chat channels |

The first two share the same trio of activation, engagement and retention, but they approach it differently. `knock-lifecycle-opportunities` starts from code and looks for moments worth messaging about. It is meant for finding notification candidates tied to onboarding, churn, trials or habit formation. `knock-product-messaging-strategy` works at the level of the whole system, and it is the one whose description mentions keeping fatigue under control. Its stated uses include planning lifecycle messaging and auditing a notification strategy.

`knock-notification-best-practices` differs in kind. Where the first skill scans and recommends and the second designs, this one is a body of guidelines, which the listing calls comprehensive. It reaches from design through writing to implementation, and it names its five channels explicitly.